Priya runs a small interview-transcription service. Her bot shows up two minutes early for a client's Zoom call and gets turned away, even though the meeting number and password are correct. The failure code is `MEETING_FAIL_OBF_OWNER_NOT_IN_MEETING`.

The Meeting SDK Bot (Linux) guide, part of the partner-built Zoom plugin in the anthropics/knowledge-work-plugins repository, says to retry. The bot joins "on behalf of" a Zoom user with that user's OBF token, and it cannot get in until that user, the token's owner, is present. The error means the owner has not arrived yet and might join soon.

The guide's callback detects the case like this:

```cpp
if (iResult == MEETING_FAIL_OBF_OWNER_NOT_IN_MEETING) {
    ownerNotPresentError = true;
}
```

Its join loop then waits `join_retry_interval_ms` (default 60000, one minute) and tries again, up to `join_retry_attempts` (default 5).